Usernames, account identifiers, organization identifiers, file paths, file contents, research data and conversation content were all absent from the error reports that the now-closed Claude Science desktop app sent. Error messages were stripped out too, and any code location that wasn't in Claude Science's own code was blanked. The app did this by redacting each report locally, on the member's machine, ahead of sending it.